**What do I get back from /setup-zoom-mcp?**

The skill, from the partner-built Zoom plugin in Anthropic's knowledge-work-plugins repository, lists five parts to its output. You get a recommended MCP strategy, connector expectations, risks and setup notes, and relevant skill links. The remaining part, hybrid boundaries, carries a condition: it is included if REST is also required, which is the situation where MCP alone is not enough and the design pairs the REST API with MCP. The result is a plan, in keeping with the skill's stated purpose of deciding when Zoom MCP is the right fit and producing a safe setup plan for Claude.